**Asking for a ZIP and receiving a single file**

A client that requests an Artifact version from Anthropic's Compliance API with `multi_file_format=zip` should not assume the body is an archive. On the Download Code Artifact Version Content endpoint, that parameter targets versions that cannot be returned as a single file, and any other version may still arrive as one file. Before unpacking the response, look at the file name the server sent: a name ending in `.zip` means an archive was delivered. That file name is in the `Content-Disposition` response header.